**Limits of `tool_addition`**

`tool_addition`, part of the Claude API beta `mid-conversation-tool-changes-2026-07-01`, announces a tool during a conversation by reference. Because it works by reference, it cannot express "the same tool, now with a different description". For the same reason, a connector whose tool list changes on reconnect has no natural append-only form. The limit matters on models with preserved thinking, such as Claude Fable 5.2, where each thinking block's `signature` records the set of `tools` and the API requires a match when the transcript is sent back.